**Where do the server lists apply in the desktop app?**

Derek runs IT for a design agency. He has deployed managed `allowedMcpServers` and `deniedMcpServers` lists, which say which MCP servers are permitted and which are blocked. Staff also add servers inside the Claude desktop app, and he wants to decide which parts of the app check those servers against his lists.

The setting for this is `desktopMcpServersListScope`. It is a string that belongs in managed settings only, and it requires Claude Desktop v6.28899.2 or later. It accepts `"code"`, `"all"` or `"off"`.

Derek has never set it, and unset counts as `"code"`, so both lists are checked in local Code tab sessions. To state that choice explicitly, he would put this in each managed source that holds his lists, apart from a Claude apps gateway policy:

```json
{
  "desktopMcpServersListScope": "code"
}
```